The **Gateways** table in Claude Tag keeps an authorization server's audience address even after the server is removed. The audience is the **Issuer URL** value, or the token endpoint if that field was left empty, and it's registered as a gateway when the server is set up. It goes on counting toward the organization's limit of 5 registered gateways. To free its place, also click **Remove** in that address's row of the **Gateways** table. Changing the server's address requires both removals, followed by connecting the server again with the new address.